**Anatomy of the Field monitor template in Claude Managed Agents**

Field monitor is a quickstart template for Claude Managed Agents. It scans software blogs for a topic and writes a weekly brief on what changed. Two files make it up: `agent.md`, which defines the agent, and `deployment-weekly-field-digest.yaml`, which runs that agent on a schedule.

The agent definition is a markdown file. Configuration sits in YAML frontmatter at the top, under the keys `name`, `description`, `model`, `mcp_servers`, `tools` and `metadata`. Everything below the closing `---` is the agent's instructions, written as ordinary markdown.

```markdown
---
name: Field monitor
description: Scans software blogs for a topic and writes a weekly what-changed brief.
model:
  id: claude-opus-5-6
  effort: low
mcp_servers:
  - name: notion
    type: url
    url: https://mcp.notion.com/mcp
tools:
  - type: agent_toolset_20260401
  - type: mcp_toolset
    mcp_server_name: notion
metadata:
  template: field-monitor
---

You track a fast-moving technical field. Given a topic and a lookback window (default 7 days):
```

The final line shown is the opening sentence of the instructions, which continue as a numbered list of five steps.

Two frontmatter details are easy to misremember. First, the template writes `model` as an object: the identifier `claude-opus-5-6` goes in a nested `id` field, and `effort: low` sits beside it at the same indentation. Second, `metadata` carries a single pair, `template: field-monitor`, which labels the agent with the template it came from.

The frontmatter contains no schedule and no spending limit. In this quickstart those settings belong to the deployment file.